Mei copied her lint skill's approval rule into the plugin's `hooks` directory and left the original at the top of the skill file as a backup. As soon as the skill starts, the approval stops having any effect.

The backup is the problem. With Claude Desktop 19.9903.1 or later, in **Auto mode**, a hook in the header of a skill, slash command, or sub-agent (the `hooks` key of the file's frontmatter) doesn't approve a tool call. Once the skill has started, a copy that stays in the header runs in place of the plugin's copy, and its approval doesn't count.

Mei needs to take the moved hook out of the header so that the plugin's copy is the one that runs. A separate part that only denies or asks can stay in the header, since those decisions still work there.